**Q: Honestly, when a vendor's clause is bad I'd rather paste in our standard language and move on. I assume the claude-for-legal SaaS skill redlines that way too?**

It does the opposite. The saas-msa-review skill in Anthropic's claude-for-legal repository tells Claude to edit at the smallest possible granularity, because "A redline is a negotiation artifact, not a rewrite." The skill's reasoning is that wholesale clause replacement is aggressive, forces the counterparty to re-read the whole clause, and discards the parts of their drafting that were fine. Surgical edits, such as striking a word, inserting a phrase or restructuring a subclause, signal specific asks and are faster to read, understand and accept.